**Q: One of our Bedrock customers has had a user profile with us for a while and now wants Enterprise Frontier Safeguards. Do I just run the standard onboarding from the top?**

Not right away. For Enterprise Frontier Safeguards (EFS) on Amazon Bedrock, Anthropic's "Other kinds of end customer" guidance comes first in three cases: the end customer already has a user profile (the record that identifies them to Anthropic), buys API access from your platform, or serves Claude to customers of their own. Yours is the first case, so read that guidance before you start.

Two general rules also apply. Onboarding is repeated for each end customer who uses EFS, and it begins only after you've chosen or set up that customer's S3 bucket and KMS key.